Henrik runs a small design studio and wants help preparing for client meetings. An earlier automation tool put him off: it emailed a half-finished summary to a client and moved two appointments without asking.

Meeting-prep and recap routines in a direct message (DM) with Claude Tag behave differently. A routine is recurring work that Henrik describes once, such as a prep note each morning and a recap each Friday. Only Henrik can read the DM where those posts appear. Claude sends nothing for him, so the Friday recap stays a draft note in the DM until he chooses to forward it himself. Claude reads his calendar, email and documents to write the notes, and it changes his calendar only when he asks. If he never requests an event, the routine leaves his schedule as it is.